**Sentry connector: full tool list**

The Sentry connector for Claude, found in the Claude marketplace on claude.com, lists 20 tools. In the order given on its listing, they are `whoami`, `find_organizations`, `find_teams`, `find_projects`, `find_issues`, `find_releases`, `find_tags`, `get_issue_details`, `get_event_attachment`, `update_issue`, `find_errors`, `find_transactions`, `create_team`, `create_project`, `update_project`, `create_dsn`, `find_dsns`, `analyze_issue_with_seer`, `search_docs` and `get_doc`. The connector's stated purpose is to access Sentry context to debug applications faster.